Strict tool use (`strict: true`) and JSON outputs (`output_config.format`), the two structured outputs features of the Claude API, are unavailable to a CMEK organization on Claude Fable and Claude Mythos models. Outside that case, Claude Fable 5, 5.1 and 5.2 and Claude Mythos 5, 5.1 and 5.2 all support structured outputs. A CMEK organization calling one of these models should omit both `strict` and `output_config.format` from the request and validate Claude's output in its own code.